Oddly, a Python service that writes tasting notes for a tea importer starts without complaint even though nobody gave it a workspace. The developer finds an address override in the shared environment file, left there by a former colleague.

The service uses `AnthropicGoogleCloud`, the beta Python client for Claude Models on Google Cloud (Anthropic managed), which is the Anthropic-operated Claude API reached through a Google Cloud project. The variable in the file is `ANTHROPIC_GOOGLE_CLOUD_BASE_URL`. It sets the base URL, and while it is set the client no longer requires a workspace ID. With both missing, the client raises an error.

The same file matters for terminal work. In the `ant` CLI, this variable or the `--google-cloud-base-url` flag overrides the URL, and that URL receives the Google token. A leftover value should be removed:

```bash
unset ANTHROPIC_GOOGLE_CLOUD_BASE_URL
export ANTHROPIC_GOOGLE_CLOUD_WORKSPACE_ID="wrkspc_..."
```